An engineer at a 3D-printing service keeps a script with hard-coded "good" values for Claude settings and compares them by hand with what the company has. It breaks on settings for which nobody knows the right answer.

Security posture, in claude.ai Organization settings, already performs this comparison for Anthropic's recommended controls. A control can have a current value (`current_value`) and a recommended value (`desired_state`). On an automatic control such as `sso_enabled`, a check compares the first with the second, and that check decides the result unless an attestation, a person's recorded statement about the control, is in effect.

Some controls have nothing to compare against. An information-only control such as `allowed_invite_domains` has no recommended value, so it is reported and not rated. The script can drop its own list and read each listed control's `rating` from the Compliance API's current-results endpoint.